**Error says my self-hosted Agent Proxy's version `is no longer supported`. Can I keep running it?**

That message means Anthropic no longer serves that version of the self-hosted Agent Proxy, and the fix is to update the proxy. You do that by updating its Claude Code, since each Claude Code version pins one proxy version, and the proxy changes version only when it restarts. Check first whether the proxy qualifies for an in-place update, and update every copy of the proxy before its runners. If your secrets file has an `identity:` entry, a newer proxy can allow cloud calls that your current one refuses. In that case, limit the entry's hosts and the grants of the proxy's cloud identity, and set the variable that blocks dangerous cloud calls, before you update.